**Pinecone plugin for Claude Code: intended users**

The Pinecone plugin for Claude Code connects Claude Code to the Pinecone vector database. Its listing in the Claude plugin marketplace says who it is meant for: developers building semantic search, RAG (retrieval-augmented generation) applications and recommendation systems. The listing also says that these developers can build such applications with full control over their vector data.